The marketplace listing for the Private Equity plugin for Claude gives an example prompt for each of four uses. Deal Sourcing: "Source acquisition targets in the healthcare IT space with $20-50M revenue". IC Memo, where IC stands for investment committee: "Draft an investment committee memo for our Series C investment in Acme Corp". Due Diligence: "Generate a due diligence checklist for a mid-market manufacturing acquisition". Portfolio Monitoring: "Build a quarterly portfolio monitoring dashboard for our Fund III companies".